Two plugins at a regional courier school came back from their checks on the same afternoon. The quiz-writing plugin was rejected outright. The lesson-outline plugin finished with no clear verdict. Their developer wonders whether one remedy covers both.

The Plugins API on Claude Platform handles them differently. The rejected plugin's content scan is `completed` with `fail`. Its `reason` names the main concern, and the developer changes the files and stores a new version. If the organization prefers to accept the concern, the failed scan can be allowed in claude.ai instead.

The other scan is `completed` with `unknown`, where the first step is only to store a new version. Should that version also read `unknown` with nothing to change in the files, support is next.

For an organization-owned plugin in a `manual` marketplace, storing means uploading a version, and members can lose the plugin if it is not pinned.